`LastMessage`, `Messages`, `IterationCount` and `IsCompleted` are the four methods for inspecting the state of a tool runner in Anthropic's Go SDK, the helper that loops between Claude and your tools. `LastMessage()` gives the most recent assistant message. `Messages()` returns the full conversation history as a copy. `IterationCount()` reports the iteration count, and `IsCompleted()` says whether the run has completed.

```go
lastMsg := runner.LastMessage()
messages := runner.Messages()
count := runner.IterationCount()
if runner.IsCompleted() {
	// ...
}
```